**What is "Claude Code Remote"? I never configured an MCP server with that name.**

*I'm new to running our team's self-hosted environment and saw it attached to our cloud sessions.*

You didn't add it; Anthropic's control plane did. Claude Code Remote is the control plane's own MCP server, and it is attached to Claude Code cloud sessions, including those in self-hosted environments (public beta on Team and Enterprise plans). Claude calls its tools for four kinds of work: creating cloud scheduled tasks, starting and steering other cloud sessions, attaching more repositories, and following pull request activity. If you don't want those tools available, you can turn them off with permission deny rules in your settings.